# Worked Example: Answering "Why Learn This When AI Can Do It?"

A statistics instructor is taking the Claude Academy course on teaching AI Fluency and has reached the lesson "AI's impact and your discipline". She is doing its exercise, "Exploring AI's Impact on Your Curriculum", as a conversation with Claude. Her messages below are illustrative.

**Step one: routine tasks.** The exercise has educators explore which routine tasks in their field AI currently automates or may likely automate soon. She writes: "Let's go through the routine tasks in introductory statistics. Which does AI already automate, and which might be next?"

**Step two: foundational concepts.** Next she discusses how that automation may change what matters for students: "Given those tasks, which foundational concepts become more important for my students, and which become less important?"

**Step three: the student's challenge.** The exercise asks for specific examples of students saying "Why learn XYZ when AI can do it?" and for compelling, discipline-specific answers. She supplies one: "A student asked why she should learn to interpret a regression when AI can do it. Help me develop an answer rooted in statistics."

**Step four: checking against the lesson.** She compares her draft answers with the lesson's three key questions:

- What gets automated in your field?
- Where does human-AI partnership add the most value?
- How do we prepare students to manage and remain accountable for AI systems in their future careers?

Her first step addressed automation directly, so she rereads her reply to the student with partnership and accountability in mind. She also draws on one of the lesson's key takeaways: AI Fluency amplifies disciplinary expertise rather than replacing it.